Priya, a platform engineer, set up span export for her company's Claude organization months ago. Some of the details are now out of date, and her plan was to remove the export setup and build a new one from scratch.

The Claude API can change the existing record instead. The record is called a telemetry destination: an OpenTelemetry (OTLP/HTTP) endpoint that receives an organization's spans. Priya updates it with `POST /v1/organizations/telemetry_destinations/{destination_id}`, where the path parameter `destination_id` is the destination's ID, which begins with `tdst_`.

That one endpoint handles three kinds of change: the destination's settings, its state (whether it receives deliveries), and which workspaces it covers. The request body must contain at least one field. On success, the API returns the `TelemetryDestination` object, so Priya can check the result in the response itself.